**The 1,568 visual-token cap is model-independent**

The cap of 1,568 visual tokens for a PDF page image is the same on every Claude model. The reason lies in how the Claude API handles PDFs: it fits each page image within the limits of the Standard resolution tier. A request to `claude-opus-5-6` and one to `claude-haiku-5-5` share that ceiling for each page. The cap covers the image only; the text extracted from the page is counted separately.